Real usage numbers, identical to those on the Claude Code status line, come back from `$.session.usage()`. Finding that call settled a gap in the original proposal for a context-window forecast mod, which had not yet identified any event or call that supplied token counts. Because the build found it, the band above the prompt reports actual figures where an estimate might otherwise have been needed. The mod in question is Token Weather, part of the anthropics/claude-code-playground repository.